Dough needs time, and so does a bakery's recipe assistant on the Claude API: it gives a step, then sits idle until the baker reports back. The developer wonders whether paying to keep the cached prompt alive longer is worthwhile.

Prompt cache writes cost 1.25x with the default duration and 2x with the 1-hour duration. The longer duration pays only through the cache misses it prevents, which makes it a fit for loops that wait on a human between turns.

Two limits apply. If the baker returns after an overnight proof, or any gap longer than an hour, the 1-hour duration costs more than the default. For pauses well short of an hour, a keep-alive request sent with `max_tokens: 0` can beat the longer duration. Cache-read prices differ by model, and the keep-alive's advantage is larger where reads are cheapest.